Windows devices are connected to Claude for Government by three named string values of type `REG_SZ` that Claude Desktop reads from machine policy. They are `"disableDeploymentModeChooser"="true"`, `"deploymentMode"="3p"`, and `"bootstrapUrl"`, which holds `https://<claude-for-government-host>/gateway-api/user/bootstrap`. An administrator may push them with Group Policy, Intune, or another tool able to write machine policy. Their location is `HKLM\SOFTWARE\Policies\Claude`, written in a `.reg` file as `[HKEY_LOCAL_MACHINE\SOFTWARE\Policies\Claude]`.